Mei, an engineer supporting a law department, wants to add a workflow to Anthropic's legal plugins that runs on a timetable, like a weekly report. She may later deploy it headless as well.

The Claude for Legal repository treats this as a new agent. Mei adds one markdown file inside the plugin:

```
<plugin>/agents/<name>.md
```

That file holds two things: scheduling frontmatter and the system prompt. If she wants headless deployment, she also adds a matching directory:

```
managed-agent-cookbooks/<name>/
```

The `<name>` is the same in both paths. The cookbook directory is conditional on wanting headless deployment, so Mei can leave it out otherwise. The repository's content can be installed as a Claude Cowork or Claude Code plugin, or deployed through the Claude Managed Agents API.